Passed at session creation, `budget` is the optional object that sets a hard spending ceiling for one session in Claude Managed Agents (beta). A session is an agent instance running within an environment. The platform keeps a running total of the session's list cost, meaning everything the session consumes priced at public list rates. Once that total reaches the budget's `max_list_cost`, the session issues no new model requests. The cap's `amount` is written in US cents, so `"500"` means $5.